A comic-book studio's pipeline has one agent delegating to a script editor, a lettering checker and a continuity tracker. The producer asks for $3 each, so that the continuity tracker cannot use up everyone's money.

Claude Managed Agents has no per-thread caps. A multiagent session, in which an agent delegates to others that run as threads, has one session budget shared across all threads. The studio sets a single total at creation, such as `"max_list_cost": {"amount": "1200", "currency": "USD"}` for $12.00, and any thread can draw on any part of it.

Each thread's consumption is priced at its own served model, so equal token counts can cost different amounts. Threads also pause independently: the cap is checked before every model request, and one thread may pause while another is still completing a request. The total can pass the cap by one model request per running thread.